**How the `#auth-ig` channel is organized**

The `#auth-ig` Discord channel holds all Model Context Protocol (MCP) authorization discussion for the MCP Authorization Interest Group. It uses one thread per topic, where a topic might be a SEP number (a proposal in MCP's SEP process), a draft name or a deployment pairing. Separate per-topic channels do not exist. Each call gets its own agenda thread containing the agenda and the meeting notes, and a link to it is cross-posted to GitHub Discussions at `github.com/modelcontextprotocol/modelcontextprotocol/discussions`, as the group governance rules require.